Sending a Claude Messages API request with human review off depends on approval from Anthropic. The approval must cover the user profile named in the request, or the organization when no profile is named or attached to the workspace. Without it, `POST /v1/messages` fails with a 400, and the caller can name a profile that has approval, move to a workspace where human review is on, or ask Anthropic support. This failure is coded `human_review_exemption_not_approved`.